After a reorganization, Elena has to add a new unit to her company's structure in nCino Mortgage. She administers the system and would like to look at what exists first, then make the addition, without leaving her conversation with Claude.

Besides its tools for people and licenses, the Claude marketplace plugin nCino Mortgage Admin MCP includes these four:

```
ncino_mortgage_create_organization
ncino_mortgage_get_organization
ncino_mortgage_get_my_company
ncino_mortgage_get_job
```

Three are named as get tools: one for an organization, one for the user's own company and one for a job. The fourth creates an organization. Going by the names, Elena's lookups match `ncino_mortgage_get_my_company` and `ncino_mortgage_get_organization`, and the addition matches `ncino_mortgage_create_organization`. Restructuring the org through conversation is one of the uses that the plugin's listing names for administrators.